**Q: I assumed an unreadable company policy in Claude Code only blocked startup. My session was already open, so why are its requests being refused now?**

Startup isn't the only thing affected. When one of your organization's deployed managed settings sources exists but can't be read, for a reason such as an I/O error rather than an operating system denial, and no other admin source supplies a policy, Claude Code also refuses:

* sign-in flows
* API requests from a session that is already running
* the `claude gateway` server

These refusals don't use the exact startup wording. They show a variant of the first line, `Unable to read managed policy settings.`, that names `allowedProviders`, the managed setting that lists which API providers Claude Code may use.